An alert that lands in Slack with no one asking about it still gets a first look by default, provided Claude judges the post to be an alert rather than ordinary conversation. The same investigation can begin from a one-line request or an existing alert thread. Its sequence is to restate the symptom, examine recent changes, error concentration and paging history side by side, suggest a fix, apply it only after a person confirms, and compare before with after. Anthropic's claude-tag-oncall plugin provides this as the `incident-investigate` skill.